# Reading the plugin inventory of a Claude Enterprise organization

The Plugins API manages the plugins of a Claude Enterprise organization. It needs an Enterprise Admin API key, and it is unavailable to Claude Platform (Claude Console) organizations and to organizations with HIPAA readiness enabled.

Plugins live in marketplaces, which belong either to the organization or to an individual member. `GET /v1/organizations/plugins` covers both kinds: it returns plugins from the organization's marketplaces and from members' personal marketplaces, sorted by `created_at` descending. The call requires the `read:plugins` scope.

These filters narrow the result:

| Filter | Value |
| --- | --- |
| `owner_type` | `organization` or `user` |
| `owner_user_id` | An ID prefixed `user_` |
| `marketplace_id` | A marketplace's ID |
| `created_at[gte]`, `created_at[gt]`, `created_at[lte]`, `created_at[lt]` | RFC 3339 timestamps |

When several filters are sent, they combine with AND. The `owner_user_id` filter still finds a member's plugins after that person has left the organization. A `marketplace_id` or `owner_user_id` that matches nothing in the organization produces an empty page and no error, so a mistyped ID can look like an owner with no plugins.

In the Python SDK, the loop over the result requests further pages automatically as it needs them:

```python
client = anthropic.Anthropic()

plugins = client.organization.plugins.list(owner_type="organization", limit=20)

for plugin in plugins:
    print(f"{plugin.id}: {plugin.name}")
```

The same path behaves differently with `POST`. `POST /v1/organizations/plugins` requires `write:plugins` and creates an organization-owned plugin together with its first version. That version becomes the served version, meaning the one members receive, and the response is the plugin object.